**Getting Claude to change code in a GitHub repository**

Suppose you want Claude to modify files in your repository, run commands, and open a pull request with the result. The right product for that work is Claude Code. Adding the repository to a chat or project through Claude's GitHub integration won't accomplish it, because that integration only lets Claude read repository content so it can answer questions with your code as context.